**Q: I'm new to this. Coding agents seem to find their way around a repo just fine, so what would a data warehouse need for an agent to read it equally well?**

It needs well-maintained metadata, which Anthropic's data team says should be treated as a first-class product. In its June 2026 article on self-service analytics with Claude, the team notes that coding agents perform well partly because codebases are legible, thanks to READMEs, type signatures and docstrings. A warehouse can be just as legible, but only if column and table descriptions, canonical metric definitions, grain documentation (what one row represents), valid value ranges, lineage, ownership and model tiering are maintained with the same rigor as the transformations themselves. That context helps the agent choose the right dataset.